Claude Duet, a proactive agent, can notice a change in one place and take the next step in another. Those places include a user's connected apps, their Claude chats and projects, and websites and services in a browser. The user can follow all of that work from one thread, even after leaving their desk. Two setup steps go with this: connect the apps where the work happens, and review which projects and sessions Claude Duet can access.